Hana maintains shell scripts for a newsroom's infrastructure. She copied a curl command that measures prompt length against `api.anthropic.com`, and it carries an `Authorization: Bearer $ANTHROPIC_API_KEY` header. Her team, however, uses Claude on Amazon Bedrock and holds AWS credentials, so she is unsure what goes in that header's place.

On Amazon Bedrock, a curl call to Claude's beta count_tokens endpoint authenticates with AWS SigV4 request signing. Three options do the job:

```bash
--aws-sigv4 "aws:amz:$AWS_REGION:bedrock-mantle" \
--user "$AWS_ACCESS_KEY_ID:$AWS_SECRET_ACCESS_KEY" \
-H "x-amz-security-token: $AWS_SESSION_TOKEN"
```

The first names the region and the signing service `bedrock-mantle`. The second passes the access key ID and secret key, joined by a colon. The third sends the session token. Hana puts them on a POST to `https://bedrock-mantle.$AWS_REGION.api.aws/anthropic/v1/messages/count_tokens`, with the model written as `anthropic.claude-opus-5-5`.